**When Claude has to work out BigQuery request shapes itself in Claude Tag**

Reaching BigQuery's API and knowing how to build requests for it are two separate things in Claude Tag. With only the BigQuery connector in place, Claude has the first and must figure out the shape of each request unaided. To supply the knowledge of how to form and run queries, an admin opens the Claude Tag admin settings, goes to the **Skills and plugins** tab, and adds a plugin that covers BigQuery alongside the connector.